**The Files API and deleting images**

The Files API lets a developer upload an image once and reference it many times by `file_id` in Claude API requests. It is also the exception to the rule on deletion: images uploaded with the Files API can be deleted there, while images otherwise sent to Claude cannot be deleted. Anthropic does not use uploaded images to train models. Its privacy policy page describes how uploaded images and other data are handled.